**I'm one photo short for a three-product layout. Claude will just duplicate one to fill the gap, right?**

Not without checking with you first. The social-content-engine skill in Anthropic's small-business plugin tells Claude never to fill an image slot with a repeated photo unless it has asked the owner. The Shopify reference explains why: "Three identical tiles in a 'three products' grid reads as a mistake, because it is one." When a slot has nothing to go in it, Claude flags it as missing and brings the question to you instead of reusing an image on its own.